Depending on the task, agentic work (Claude running code or handling files and handing back finished work) can use more tokens than a quick chat, so a Claude Enterprise admin planning spend has reason to check how much of it is happening. For an organization-wide picture that spans products, the admin opens the Overview page of the Analytics dashboard and reads the beta chart titled "How agentic is their work?".